Some gateways in front of the Claude API let through only the fields and betas they recognize. Such a design needs an update to support Claude models with preserved thinking, where an edit to earlier history can leave thinking invalid and callers may want to send `"drop_block"` instead of deleting that thinking by hand. Two additions give them that choice. One is the request field `thinking.block_binding`. The other is a beta name that must be accepted inside the `anthropic-beta` header: `thinking-binding-controls-2026-08-01`.